**Q: I teach and I rarely know the standard's code offhand. If the lesson planning skill searches by topic words, does a standard have to contain all of them to show up?**

It doesn't. In the Learning Commons Knowledge Graph tool `find_standard_statement`, `keywords` is a list of topic words or phrases, and a standard matches if any one of them appears in its description:

```
find_standard_statement(keywords=["<word or phrase>", "<word or phrase>", …], academicSubject="<subject>")
```

The `k12-lesson-plan-creation` skill in anthropics/k12-teacher-skills starts with this search when no code is provided. It has Claude pick the best match from the returned `standards` array. That standard's `code` can then seed a follow-up code search for related standards, for example by using its parent prefix to pull the whole family.